A developer maintains a Linux attendance tool for an online course. When a learner's connection drops and returns, the tool sometimes logs them twice, and it loses track of people held outside the meeting before being admitted.

The event and state handling check in the Zoom plugin's "Meeting SDK Linux 5-Minute Preflight Runbook", in Anthropic's `knowledge-work-plugins` GitHub repository, gives three rules for Zoom Meeting SDK integrations that apply here.

First, correlate meeting and session state changes with participant identity and role, so each change is tied to a specific person. Second, handle reconnect and waiting-room transitions explicitly. Third, keep callback, promise and event handlers idempotent, meaning that running one again produces no additional effect. The runbook's stated reason for that last rule is to avoid duplicate actions, such as recording the same learner a second time.